**How to Create Embeddings with the `voyageai` Python Package**

These steps follow the embeddings guide in Anthropic's Claude Cookbooks repository. An embedding is a vector of floating point numbers that represents a piece of text.

1. **Get a key.** Sign up on Voyage AI's website at dash.voyageai.com and obtain an API key. For convenience, store it in an environment variable:

```bash
export VOYAGE_API_KEY="<your secret key>"
```

2. **Install the package.** Voyage embeddings are available through the official `voyageai` Python package or through HTTP requests. For the Python route, run:

```bash
pip install -U voyageai
```

3. **Create a client.** Calling `voyageai.Client()` with no arguments picks up `VOYAGE_API_KEY` automatically. As an alternative, pass the key yourself with `voyageai.Client(api_key="<your secret key>")`.

4. **Embed your texts.**

```python
import voyageai

vo = voyageai.Client()
texts = ["Sample text 1", "Sample text 2"]
result = vo.embed(texts, model="voyage-2", input_type="document")
print(result.embeddings[0])
print(result.embeddings[1])
```

5. **Read the result.** The attribute `result.embeddings` is a list with two embedding vectors in it, one for each sample string, and each has 1024 floating-point numbers.

The call above sets only some of the method's arguments. The guide lists the full signature as:

```
voyageai.Client.embed(texts : List[str], model : str = "voyage-2", input_type : Optional[str] = None, truncation : Optional[bool] = None)
```

Leaving out `model` selects `voyage-2`, the default. The guide's recommended model options are `voyage-2` and `voyage-code-2`. Both `input_type` and `truncation` are optional and default to `None`.